Replacing, raising or coming back to a goal is reported in an extra sentence starting "Goal change:", which states the kind of change, the old and new goal, and any proved result with its ledger entry number and how many verify queries have certified it. For a raise, the full paths of the answer files holding the proof are added. That sentence is exempt from the under-150-word limit on the rest of the reply, which covers concluded or not, counts of query files and attempt queries, and a one-sentence target. The judge sends this after rewriting `DIR/notes.md`, closing each plan step of `/math-proof:siege` in Anthropic's math-proof plugin.